# Worked example: counting requests for a tunnel report

Suppose a team has 45 tunnels, 5 of them archived, and wants a report built from List Tunnels (`GET /v1/tunnels`) in the Claude API's Tunnels API. That API is in research preview, needs the `anthropic-beta: mcp-tunnels-2026-06-22` header, and may change without a deprecation period.

**Scenario A: no query parameters.** Archived tunnels are excluded because `include_archived` defaults to false, which leaves 40. Since `limit`, the cap on tunnels per page, defaults to 20, one call cannot return all 40. The first response carries a string in `next_page`, and the script sends that cursor as `page` to get the rest.

**Scenario B: `include_archived=true`.** All 45 tunnels now qualify. At 20 per page at most, the script needs at least three calls.

**Scenario C: `include_archived=true&limit=1000`.** The largest permitted page size, 1000, leaves room for all 45 in a single page. The script should still test `next_page` and finish only when it is null.

**Choosing report columns.** Each element of the response's `data` array is a `BetaTunnel` object. The sample tunnel object for this endpoint, with placeholder values, looks like this:

```json
{
  "id": "id",
  "archived_at": "2019-12-27T18:11:19.117Z",
  "created_at": "2019-12-27T18:11:19.117Z",
  "display_name": "display_name",
  "domain": "domain",
  "type": "tunnel"
}
```

The team picks `id`, `display_name`, `domain`, `created_at` and `archived_at` as columns and drops `type`, whose sample value is `"tunnel"`. Rows arrive newest first, so a report in that order needs no extra sorting.